# Worked example: taking a pull request back from PR Steward

Dana has write access to a GitHub repository where PR Steward, the agent that pushes fixes to pull requests, is on. The repository's `.claude/skills/steward/SKILL.md` tells it to work on failing checks.

**Start.** Dana's open pull request has no `claude-pr-steward-watching` label, so she begins a top-level comment with the start command:

```text
@claude steward
```

**A disagreement.** In her own PR Steward settings, Dana had turned off **Failing CI and merge conflicts**. After PR Steward starts, the repository's file applies where it disagrees with her settings, so PR Steward pushes a fix for a failing test. Her comments on the pull request override her own settings there, and a comment that asks PR Steward to stop or hold off overrides the repository's file as well.

**Stop.** Dana dislikes the fix. Reverting right away is risky, because PR Steward can make the same fix again. She stops it first:

```text
@claude unwatch
```

`@claude steward stop` does the same, and so does `@claude stop` as the whole comment. `@claude babysit`, `@claude watch`, `@claude babysit stop`, and `@claude watch stop` are other spellings of the start and stop commands. PR Steward removes its labels and posts a confirmation.

**Revert.** With PR Steward held back, Dana reverts the unwanted commits by `Claude <noreply@anthropic.com>` and pushes her own fix. Neither her push nor her later comments restart it.

**Restart.** The next day she adds the `claude-pr-steward-watching` label again. Commenting `@claude steward` would also have restarted PR Steward.